If you push to a GitHub pull request and no new Claude review appears, the cause can be expected behavior in Code Review, the Team and Enterprise review feature. For some pushes, it holds on to the result that it already produced. Automatic reviews also don't start on drafts or forks. Outside those cases, in a repository where reviews run automatically, either opening a pull request or pushing to it can trigger one.